Starting a job at a desk, looking in on it from a phone and collecting the finished result from any location is the cross-device pattern Anthropic sums up as "Your work follows you." It arrived with the mobile and web release, announced July 7, 2026, of Claude Cowork, the product in which Claude carries out tasks a user delegates.